**Q: I'm new to this and a bit wary of setup work. My guess is that the artifacts in Claude for Legal start out blank, so I'd have to load my own matters before I can tell what one does. Is that how it goes?**

No, they don't start blank. According to Anthropic's changelog, each artifact in the Claude for Legal gallery opens with an example. An artifact is an interactive tool, such as a tracker or dashboard, made for a specific legal task. The example lets you see how the work comes together before you add anything of your own. If you open Tabular review or Matter board, for instance, you can look through the example first and then adapt the artifact with your own data and connectors.